Accuracy in Claude-based support ticket classification starts with the labels themselves. The better a system defines its categories, the more effectively Claude can route tickets within it, and the relationship is one of direct proportion. The crucial asset is therefore a well-defined list of user intent categories, meaning the set of classes describing why customers contact support.